**How long must old messages stay for an async tool call that spans a compaction?**

*New to the Claude Messages API. My render job was mid-run when the automatic summary appeared.*

If the call's latest `tool_result` before the `compaction` block has `status: "running"`, send the block back as you normally would and retain every original message ahead of it. Remove them and the API can't pair the call's later `tool_result` blocks with the call, so the request returns the `unexpected tool_use_id` error.

The job finishing doesn't release you: keep the messages after the call ends. With threshold compaction (beta, `compact_20260112`), the point to drop them is a later `compaction` block that has a summary and had no call running at it. Everything before that later block can then go.